**Q: How do I make an EFS workspace through the UI? My bucket is already connected.**

Open the Workspaces page in the Claude Console, at https://platform.claude.com/settings/workspaces, and follow **Create workspace**. Do this as an Organization Admin, in the organization that carries your customers' traffic. Select **Enterprise Frontier Safeguards** (EFS), then choose your bucket for both of the storage settings. If you use a customer-managed key, select it as well, keeping in mind that attaching the key is permanent. These are the Claude Platform steps for a company that holds the bucket itself. You skip this step if all your customers hold their own key and bucket, and Amazon Bedrock has a separate procedure.